Prefilling Claude's response, in which the developer writes the opening text of the reply in advance, was extended to tool use in the Claude API on January 15, 2025. The update allowed a prefill when tools were being used. It was announced on the same day as a prompt caching update that made cache breakpoints read automatically from the longest previously cached prefix.